**Q: So Cyera simply pointed Claude at its raw Snowflake data and let everyone ask questions?**

Not quite. Cyera did open self-service data analytics to the whole company through Claude, but over a governed Snowflake semantic layer. Anthropic's case study describes that layer as 40 documented tables organized by department, built by Cyera's data engineering team to make the newly governed data usable. The team paired it with a built-in skill covering company-specific definitions and conventions. Governance came from a separate step, in which Cyera used its own platform to map who could reach which Snowflake tables and re-scoped permissions where needed.